Before approving a trial of a code scanner, a vice president of engineering wants to hear what actual users say about speed and fit with their workflow. Anthropic's Claude Security public beta announcement includes customer quotes on both points. One customer said: "Claude Security helps us accelerate how we generate and secure new code at the scale and speed of DoorDash— it surfaces deep vulnerabilities accurately, and pipes findings right into our workflows so engineers can act on them in context." Another said its strongest signal is how quickly a finding turns into a PR (pull request) it can actually merge, not a ticket, and added: "We've used patches built with Claude Security to close real vulnerabilities in minutes, not days." These are customers' own reports, as published by Anthropic.